An HVAC contractor photographs a supplier invoice on the hood of his van, and sunlight washes out most of the amount. He sends the picture along with the rest of the week's bills.

The ap-processor skill, which handles accounts payable in Anthropic's Small Business plugin, tells Claude not to guess the total. Its bad example reports USD 1,847.00 from a photo where only "1,84" was visible. Its good example reads:

```
Watsco, invoice 40218 — total unreadable, glare across the amount block.
Vendor, date, and PO are clear. Send me the figure or a better photo and
this one's ready.
```

PO stands for purchase order. The skill reasons that the extracted total feeds the coded entry, the payment run and the cash forecast. A confident wrong number is worse than a blank, it says, because nobody checks a number that looks fine.